Declaring `get_order_status` on an agent while leaving it out of the worker's registered tools creates a gap, because a self-hosted sandbox worker in Claude Managed Agents (beta) answers nothing it wasn't given. Unless another worker or a client serves that custom tool (a tool run by your code), the session halts and remains halted until the result is posted. The stop reason reported for this pause is `requires_action`.